**Request flags in the `ant` CLI**

Flags in `ant`, Anthropic's CLI for the Claude API, carry the fields of a request. A scalar field, such as an agent's name, maps directly to a flag like `--name`. A structured field, such as the `model` object on `beta:agents create` (Managed Agents, beta), accepts two syntaxes: relaxed YAML, where keys are unquoted, or strict JSON.

```sh
# relaxed YAML
ant beta:agents create --name "Research Agent" --model '{id: claude-opus-5-6}'

# strict JSON
ant beta:agents create --name "Research Agent" --model '{"id": "claude-opus-5-6"}'
```

Both commands set the same `model` object.